The `safeguards-data/slab/` path, located within your organization's folder of the bucket, is where you look for new objects while testing a workspace with Enterprise Frontier Safeguards (EFS) turned on. This applies to the EFS beta on Claude Models on Google Cloud (Anthropic managed). A new object at that path is evidence that your change took effect under one condition: no other workspace is already sending data to the same bucket. When another workspace is, the object isn't evidence, and you ask your Anthropic account team before real traffic begins.